**A DCF build from start to handover**

The dcf-model skill in Anthropic's anthropics/financial-services repository gives Claude a sequence for building a discounted cash flow (DCF) valuation in Excel. It runs in three stages.

*At the start.* Claude gathers market data first. It checks which MCP servers (data connectors) are available, uses web search or fetch for stock prices, beta and other market metrics, and asks the user when specific data is needed. Historical financials come next: MCP servers such as Daloopa, then a request to the user if MCP does not have them, then manual extraction from 10-K filings on SEC EDGAR as a fallback.

*During construction.* For a standalone file, the workbook is written with the Python library openpyxl, using formulas rather than hardcoded values and following the xlsx skill's conventions for formulas and formatting. Fill colors are applied only when the user asks for them or specific brand guidelines are provided.

*Before delivery.* This stage is mandatory. Claude verifies the structure: Bear, Base and Bull scenario blocks with assumptions across the projection years, and a working case selector whose formulas point at the correct blocks. The workbook has two sheets, DCF and WACC (weighted average cost of capital), with the sensitivity tables at the bottom of the DCF sheet, fully populated with formulas, and not on a sheet of their own. Every hardcoded input has a cell comment, and major sections have professional borders. Claude then recalculates:

```
python recalc.py model.xlsx 30
```

A `status` of `"errors_found"` sends Claude to `error_summary` and TROUBLESHOOTING.md. It fixes the errors and runs the command again until `status` reads `"success"`, which means zero formula errors.